The Verification Portal, at `portal.anthropic.com`, is where organizations apply to Anthropic programs such as the Cyber Verification Program. It is also where an end customer of your Claude-based platform connects their user profile, the record whose ID you send on their requests, to their own Anthropic organization. You create an enrollment link for that user profile and hand it to them, and they do the linking in the portal. Some cloud platforms also require you to link your cloud accounts.